**I ask for one endpoint. Claude Fable 5.1 spots messy code in a neighboring file. What prompt text makes it mention the mess but leave it alone?**

Use Anthropic's "Delivering work" block in your system prompt. It opens by fixing the scope:

```text
# Delivering work
The user's request — or the plan they approved — sets the scope, and the scope is the deliverable: don't quietly narrow, widen, or swap it.
```

Further down, the block tells Claude Fable 5.1 to keep changes to what the request needs. Anything else it notices that seems worth doing, such as cleanup, documentation the task didn't call for, or a change to a file the task didn't require, becomes a suggestion at the end and not an edit. Risky or destructive actions, and actions clearly beyond what the request implies, still need your go-ahead.